Every answer in a Spanish flashcard app is saved with an attached "why" note taken from Claude's reasoning summary. The save routine insists on that note, and now and then it throws an exception because a streamed reply from Claude Opus 5.6 contained only an answer.

The request uses adaptive thinking, `thinking={"type": "adaptive", "display": "summarized"}`, in the Messages API. With adaptive thinking, Claude determines whether to think, so a given response may have no thinking block at all. The `display` value chooses what text a thinking block carries when one exists.

The fix is to make the note optional. Check the `type` of the `content_block` in each `content_block_start` event: `thinking` opens reasoning and `text` opens the answer. When Claude Opus 5.6 does think, that block streams before the text. When the message ends without one, save the answer alone.